**Q: I wanted a whole quarter of Claude Enterprise costs in one call to the legacy cost report, ending at 23:59:59 on the last day. Will that work?**

Not in one range. `GET /v1/organizations/analytics/cost_report` (legacy, Claude Enterprise plan, `read:analytics` scope) accepts a range of at most 31 days, so split the quarter into several requests.

The `ending_at` parameter is optional and exclusive: the instant you give is not included. When omitted, it defaults to the earlier of now and `starting_at` + 31 days. A `starting_at` or `ending_at` in the last second of a minute, such as 23:59:59, counts as the start of the next minute. For all of March, midnight on April 1 states the end directly:

```http
GET /v1/organizations/analytics/cost_report?starting_at=2026-03-01T00:00:00Z&ending_at=2026-04-01T00:00:00Z&limit=31
```